Not every GET request under `/v1/environments/{id}` on Claude Platform on AWS needs the same AWS IAM permission. Polling through `GET /v1/environments/{id}/work/poll` uses the GET method, yet it is authorized by `ProcessEnvironmentWork`. A dashboard that only displays an environment, its work items (`/work` and `/work/{work_id}`) and its statistics (`/work/stats`) does not call the polling route. The action covering those reads, along with `GET /v1/environments/{id}` itself, is `GetEnvironment` in the `aws-external-anthropic` namespace.